# How to limit and watch spending in Claude Managed Agents

Use these steps when a research agent on Claude Managed Agents (beta) needs a predictable cost. A session here means a single run of a previously created agent.

**1. Give the session a hard ceiling.** Pass `budget` when you create the session. The amount is expressed in cents, and misreading the unit is an easy mistake:

| Amount written | Cap |
|---|---|
| "500" | $5 |
| "2000" | $20 |

**2. Plan for the pause.** A session that hits its cap pauses with `budget_reached`. To let it continue, either change the budget or remove it.

**3. Cap recurring work as well.** If the agent runs on a cron schedule, it uses scheduled deployments, a feature consisting of deployments and deployment runs, with both pause and auto-pause. Spend limits for these are called deployment budgets.

**4. Trim what the web tools bring in.** The `web_search` and `web_fetch` tools are configured on the toolset `configs` entry. Set `max_content_tokens` to put an upper bound on fetched content. If the job has no use for one of the tools, turn it off with `enabled`. The same entry carries `user_location`, which localizes search.

**5. Look at where the money went.** Open the session in the Console session viewer, which requires no code. It displays cost next to the transcript, per-tool stats and threads, so you can compare spending with tool activity. To point a colleague at one particular event, add `?event={event_id}` to the link, and it opens on that event.